**Questions and answers: from trends to ranked recommendations**

These answers concern the performance-report skill, found in the Marketing plugin of Anthropic's knowledge-work-plugins GitHub repository, which builds marketing performance reports.

*How does Trend Analysis differ from Insights and Observations?*

Trend Analysis deals with movement over time. It covers the week-over-week or month-over-month trend, notable inflection points along with their causes, seasonal or cyclical patterns, and a comparison to benchmarks or targets. Insights and Observations deals with what the numbers do not make obvious alone: less visible patterns in the data, audience behavior, the content or creative themes that resonated, and outside influences such as seasonality, news and competitive moves.

*What does each recommendation contain?*

There are five parts. The first is what to do. The second is why, and the reason has to be linked to a specific insight from the data. The third and fourth are expected impact and effort to implement, each rated high, medium or low. The fifth is priority, which is immediate, next sprint or next quarter.

*How are recommendations ranked against one another?*

The skill sorts them in a 2x2 matrix with impact on one axis and effort on the other:

| | Low Effort | High Effort |
|---|---|---|
| **High Impact** | Do first | Plan for next sprint |
| **Low Impact** | Do if time allows | Deprioritize |

*What happens to a cheap change that promises little?*

Low impact combined with low effort falls under "Do if time allows". Only the pairing of low impact and high effort is marked "Deprioritize".

*Is costly work dropped?*

Not when its impact is high. A high-impact, high-effort recommendation is marked "Plan for next sprint", while a high-impact one that takes low effort is marked "Do first".